Which lines in a transcript did Claude verifiably produce? A developer at an e-commerce company is building an internal tool that scores Claude Code answers and wants to avoid scoring anything else. Each message from the Compliance API's local session messages endpoint (Claude Enterprise, sessions on users' machines) has a `provenance` field describing how its content was captured.

The common value is `null`, meaning verified content captured by the Claude API. Otherwise it is an object, and `provenance.type` names the exception:

- `content_unavailable`: the content cannot be returned. `content` is empty and `provenance.reason` gives the cause.
- `client_asserted`: assistant history supplied by the client that matched no captured response, so its authorship is unverified.
- `synthetic_marker`: a record the endpoint generated itself, like the stand-in for the system prompt.

The scorer should keep messages where `role` is `assistant` and `provenance` is `null`.